**I want to pull access to several Claude chats I shared a while back. Is there a quicker way than opening each conversation?**

Yes, you can do it from Claude's list of shared chats. Go to Settings > Privacy, find the Your data section, and click "Manage" next to Shared chats. A Shared chats modal opens with your shared chats listed. Each listed chat has an "Unshare" option beside it, and clicking it revokes access to the last snapshot that you shared for that chat. Work down the list and click "Unshare" on each conversation that you no longer want others to view.